Reason codes in Claude Platform's Access Transparency feature define when Anthropic personnel may access customer content. Human access occurs only under a published reason code, and the purposes are limited to two: safety review and incident response. Access Transparency is the capability that records human views of an organization's covered content as `anthropic_access` activities in the Compliance API Activity Feed, so each recorded view took place under one of the published codes.